A moving company's inventory app sends a customer's walkthrough notes to Claude, gets an unusable reply, resends, and gets another. Both stop with `schema_enforcement_failed`, the stop reason that models later than Claude 5.5 can return when a structured outputs response on the Claude API doesn't match its JSON schema.

After a second failure, the next move is to read the prompt and the schema side by side and confirm that they ask for the same keys and values. Suppose the prompt says "give each item a `box_size` of small, medium or huge" while the schema names the key `size` and allows only `S`, `M` and `L`. The two disagree, and the developer should edit one to match the other before resending. If they already agree, the request should be logged or passed to a person.